An AI agent that works over Zoom data through tools is the case where Zoom MCP is the primary recommendation. Deterministic backend automation is treated differently, since Claude is told not to substitute MCP-only guidance for it. Both the recommendation and the restriction belong to choose-zoom-approach, an architecture-selection skill in the partner-built Zoom plugin found in Anthropic's knowledge-work-plugins GitHub repository.